**Q: My gitlab.com remote uses an SSH host alias. I figured that makes no difference to Claude Code, but `/ship` reviews my change and commits nothing. Related?**

It can be. When a gitlab.com, bitbucket.org, or Azure DevOps remote has an address that uses an SSH host alias, `/ship` can go to the review and commit nothing. You also won't see a `/ship didn't commit or push` message explaining it.

Fix it in this order. First, switch the remote to its `https` address, which on GitLab needs to end in `.git`. After that, push the branch yourself.